List API Keys is the Claude API endpoint that lists an organization's API keys. It uses the GET method on the collection path:

```
GET /v1/organizations/api_keys
```

No key ID appears in this path. That sets it apart from the other five organization API key endpoints (retrieve, update, enable, disable and revoke), each of which includes an `{api_key_id}` segment naming one key.